A platform engineer named Tomasz runs Claude Code through Bedrock. After an update he learns that auto mode's classifier has moved to the server by default, and he wants one test machine to opt out while he compares the two setups.

The move came in Claude Code 2.1.278 (September 19, 2026), which also supplied the opt-out. Setting `CLAUDE_CODE_AUTO_MODE_SERVER` to `0` opted out of the server-side classifier on Bedrock, Vertex, Foundry and gateways:

```bash
export CLAUDE_CODE_AUTO_MODE_SERVER=0
claude
```

The opt-out was listed for those four platforms only, although the new default also covered Claude API and Enterprise users. Tomasz should weigh the cost first, because the server-side classifier he is leaving does not charge for classifier overhead. He can check the result in the `Auto mode server` row of `/status`.